**Joining two prompts into one argument breaks session start at 128 KB**

Suppose a platform engineer runs Claude Code cloud sessions on their own Linux hosts through a self-hosted environment, a public beta for Team and Enterprise plans. Their wrapper script, which the runner process launches instead of Claude Code, concatenates the control plane's prompt and the team's instructions and passes the result as one `--append-system-prompt` value. Once the combined value hits 128 KB, the session fails as it starts. The runner records this as `Session <id> finished: failed — reason: child exited 126: ... Argument list too long`.